A rate limit group is the unit that each entry in a Rate Limits API response represents. In this part of the Claude Admin API, a model group lets several model versions share a single set of limits. The remaining groups cover the Message Batches API and the web search tool. The `group_type` query parameter narrows the list to one type of group.